**Bad key settings in the MCP Inspector**

`MCP_INSPECTOR_SECRET_KEY_FILE` and `MCP_INSPECTOR_SECRET_KEY` are the two variables that can supply the key for the MCP Inspector's secrets file, the first as a file path and the second as the key itself. If both are set, or if the key file is missing, unreadable or empty, the Inspector refuses to read or write the secrets file. It does not fall back to plaintext. The reason appears in the log and in the footer of the settings dialogs.